**Create request with full history plus the block looked successful**

Q: To preserve a running async tool call, I created a new message thread containing all the old messages followed by the `compaction` block. I got a normal reply. So this trick works?

A: The reply is misleading. When the block has a summary, the Claude API serves a create request that retains the messages before it, but doesn't store it as a thread, and nothing in the response tells you. Every continue request afterward returns a 404 error.

Moving the call's turns after the block fails too: a thread started from the block has no record of running calls and can't accept their later results. With threshold compaction (beta), send the conversation without `thread` until a later block has a summary and no running call.